**When the Next Program Rejects What `ant` Printed**

Each entry below starts from a complaint about output from `ant`, the Claude API's CLI, and ends with the flag that resolves it.

**"The JSON parser fails on the first character."** Check for `--format pretty`. Despite its name, that format is not neatly spaced JSON: it draws a box around the response for a person to read. Indented JSON comes from `json` or `auto`. The complete set of values is `auto`, `json`, `jsonl`, `yaml`, `pretty`, `raw` and `explore`.

**"`grep` returns a fragment of an item."** Indented JSON spreads one item over many lines. `--format jsonl` places each list item on its own line, so `grep` and `head` return complete objects. List endpoints paginate automatically, which means no paging loop is needed in the script.

```bash
ant models list --format jsonl | head -n 2
```

**"My string arrives wrapped in quotes."** Add `--raw-output`, or `-r` for short. It prints string results bare, as `jq -r` would.

**"The downstream tool expects YAML."** Use `--format yaml`:

```bash
ant models retrieve --model-id claude-opus-5-6 --format yaml
```

```yaml
type: model
id: claude-opus-5-6
...
```

For a list or a stream, the items or events arrive together as a single YAML list that a YAML parser accepts.

**"I asked for YAML and got plain lines."** The command combines `--format yaml` with `--raw-output`. In that combination, strings selected by `--transform` (a GJSON path) print one after another as plain lines. Remove `--raw-output` to get the YAML list back.